`service_tier` is the dimension for tracking Priority Tier in the legacy Usage and Cost API for Claude Console organizations. Filter or group the usage endpoint, `/v1/organizations/usage_report/messages`, by this dimension, and the entries with the value `priority` are Priority Tier usage. The usage endpoint is the right place because the cost endpoint, `/v1/organizations/cost_report`, does not include Priority Tier costs, which follow a different billing model.